**Role setting in Anthropic's generated prompt templates**

Role setting is a prompt engineering best practice in which Claude is encouraged to take on the characteristics of an expert at the chosen task. It is one of the practices used in templates from the Anthropic Console prompt generator, announced on May 20, 2024. Anthropic's content moderation example sets the role like this:

```
You will be acting as a content moderator to classify chat transcripts as either approved or rejected based on a provided content moderation policy.
```